A game studio runs a Claude agent that triggers long asset builds. In live sessions the agent uses the wait tool, and the studio's code sets `status` on a `tool_result`. To cut costs, an engineer wants to replay hundreds of these agent requests overnight at the discounted rate.

The discounted route is the Message Batches API, which processes Messages API requests asynchronously at 50% of standard prices. Tools in general work in a batch, but async tools do not. A batch request can't use the wait tool, and it can't carry `status` on a `tool_result`.

The engineer has two choices for each request. It can be rewritten without the wait tool and without any `status` on its tool results, with ordinary tools added through `.addTool()` in the Java SDK. Otherwise it stays out of the batch.